**I do research at a university, and my brother runs a high-volume startup. We were both wondering: does anyone pay less than list price for the Claude API?**

Possibly, though neither discount is guaranteed. The standard usage tiers pay the published model prices. For your brother, volume discounts might be available to high-volume users, and they are negotiated case by case. For you, academic and research discounts might be available.

Enterprise customers with specific needs can discuss custom rate limits, volume discounts, dedicated support and custom terms. To open that conversation, email sales@anthropic.com or contact sales from the Claude Console at https://platform.claude.com/spending/rate-limits.